**A conversation during an on-call handover**

Priya was handing the pager to Tomás, who had just joined a team whose Python service uses Claude Models on Google Cloud (Anthropic managed). That offering is the Claude API, run by Anthropic and reached through a Google Cloud project. She showed him how the service creates its client:

```python
from anthropic import AnthropicGoogleCloud

client = AnthropicGoogleCloud()
```

"The class name says Google Cloud," Tomás said. "If a call comes back with an API error overnight, do I open a case with Google?"

"With Anthropic Support," Priya answered. "We get to the API through our project, but API errors are Anthropic's to handle."

He asked what to do if traffic outgrew the rate limits. She explained that rate limits also sit with Anthropic Support, and that the team can ask for higher limits. The rate limits documentation for Claude Models on Google Cloud (Anthropic managed) is where to look when making that request.

"And if a product manager has a question about one of the models?"

"That's Anthropic Support again, because it covers Claude itself." She pasted the link into the handover notes: https://support.claude.com/en/articles/9015913-how-to-get-support.

Tomás wondered what was left for Google. Priya told him to sort each problem by its subject. If the subject is the Google Cloud account, access, or billing, Google Cloud Support handles it. If the subject is a model, an API error, or a rate limit, it goes to Anthropic Support. He wrote the two lists at the top of the notes.